**Q: Alert thresholds in the Zoom Linux quality-bot sample?**

Packet loss above 5% and frame rate below 15 fps. The Monitoring & Quality Bot example in the Zoom plugin's Meeting SDK Linux guide reads jitter and `packet_loss_percent` from `GetAudioStatistics()`, and fps and width from `GetVideoStatistics()`. It checks each stats pointer for null before using it. `meeting_info` below comes from `meeting_service->GetMeetingInfo()`:

```cpp
auto* audio_stats = meeting_info->GetAudioStatistics();
if (audio_stats) {
    int jitter = audio_stats->jitter;
    int packet_loss = audio_stats->packet_loss_percent;
    if (packet_loss > 5) {
        alert("High packet loss: " + std::to_string(packet_loss) + "%");
    }
}

auto* video_stats = meeting_info->GetVideoStatistics();
if (video_stats) {
    int fps = video_stats->fps;
    int resolution_width = video_stats->width;
    if (fps < 15) {
        alert("Low FPS: " + std::to_string(fps));
    }
}
```